**Classic project URL IDs and the project tags endpoints**

The ID in a classic project's URL isn't accepted by the Claude Admin API's project tags endpoints, which are in beta. It lacks a prefix that the endpoint expects, and any ID without such a prefix returns a `400` error. No error code comes with the response, so a handler that relies on `error.details.error_code` learns nothing from that field.